A 30-day FDA review comes first, and institutional review board (IRB) approval second, before a study of an implant, life-support device, or device of substantial diagnostic/therapeutic importance can begin. This full Investigational Device Exemption (IDE) also brings investigational labeling, safety reports and annual FDA reports, and it applies to Significant Risk devices. Devices that don't meet those criteria are Non-Significant Risk (NSR): their studies start once the IRB approves with an NSR determination, under an abbreviated IDE that FDA may audit. Anthropic's clinical-trial-protocol skill summarizes 21 CFR 812 this way in Section 10.6.